The Anthropic account team approves an organization as a platform for Enterprise Frontier Safeguards (EFS, beta) on Claude models on Google Cloud (Google managed). Give them your organization's name, say whether you'll use your own encryption key, and list the number of each project that will call Claude with EFS. This command prints a project's number:

```bash
gcloud projects describe PROJECT_ID --format='value(projectNumber)'
```

Accept the EFS terms for customer use when the team asks you to.